**Pointing an update at the right user profile**

An ID that begins with `uprof_` names a user profile on the Claude API, meaning a record of an entity that a platform serves. When a profile is changed through the beta Update User Profile endpoint, that ID goes in the URL path as the parameter `user_profile_id`:

```
POST /v1/user_profiles/uprof_011CZkZCu8hGbp5mYRQgUmz9
```

Alongside the path, the request may carry `anthropic-workspace-id`, `anthropic-beta` and `anthropic-version`. Each of these three headers is marked optional for this endpoint.